**Q: I stored an OAuth credential for an MCP server in a Managed Agents vault. Does the Rust SDK have a call to validate it?**

Yes, the method is `mcp_oauth_validate`. In the Anthropic Rust SDK, it is on the beta accessor `client.beta().vaults().credentials()`, which manages the credentials inside a vault, and it takes a `CredentialMcpOAuthValidateParams` value:

```rust
// params is a CredentialMcpOAuthValidateParams
client.beta().vaults().credentials().mcp_oauth_validate(params).await
```

The request is `POST /v1/vaults/{vault_id}/credentials/{credential_id}/mcp_oauth_validate`, so the path names both the vault and the credential. Awaiting the call returns a `BetaManagedAgentsCredentialValidation`, which is a different type from the `BetaManagedAgentsCredential` that `retrieve` returns.